# Briefing: the slack-gif-creator skill

**What it is.** A skill is a folder of instructions, scripts and resources that Claude loads dynamically for a specialized task. `slack-gif-creator` is one such skill in Anthropic's `anthropics/skills` GitHub repository, defined in `skills/slack-gif-creator/SKILL.md`. It supplies knowledge and utilities for creating animated GIFs optimized for Slack: constraints, validation tools and animation concepts.

**When it applies.** The skill's description says to use it when users request animated GIFs for Slack, and it gives the sample request "make me a GIF of X doing Y for Slack."

**The constraints it sets.** The skill distinguishes two kinds of Slack GIF and lists these targets:

| Setting | Value | Note |
|---|---|---|
| Emoji GIF dimensions | 128x128 | Recommended |
| Message GIF dimensions | 480x480 | |
| FPS (frames per second) | 10-30 | Lower gives a smaller file |
| Colors | 48-128 | Fewer gives a smaller file |
| Duration | Under 3 seconds | Applies to emoji GIFs |

**How a result is checked.** The module `core.validators` tests whether a GIF meets Slack requirements. It has two functions: `validate_gif` performs a detailed validation and returns two values, `passes` and `info`, while `is_slack_ready` is the quick check.

```python
from core.validators import validate_gif, is_slack_ready

# Detailed validation
passes, info = validate_gif('my.gif', is_emoji=True, verbose=True)

# Quick check
if is_slack_ready('my.gif'):
    print("Ready!")
```